`Not run in /<name>`, `Ran anyway in /<name>` and `[not run: blocked by hook` are three Claude Code messages with a shared origin. They come from `/security-review` or from a skill that injects dynamic context. All three relate to PreSkillShellCommand decision control, which is the topic to look into when any of them appears.